A property-inspection app isolates every report in a throwaway container whose entrypoint is a CLI command. Now the agent should remember past defects per building, and the notes never appear inside those containers.

For self-hosted Claude Managed Agents sessions, the `ant` CLI worker doesn't mount memory stores. Keep `ant beta:worker poll --on-work` (or the SDK poller) on the host, but build the image around the SDK worker instead of `ant beta:worker run`. A Python entrypoint:

```python
import asyncio, contextlib, signal
from anthropic import AsyncAnthropic
from anthropic.lib.environments import EnvironmentWorker


async def main() -> None:
    async with AsyncAnthropic() as client:
        task = asyncio.create_task(EnvironmentWorker(client, workdir="/workspace").handle_item())
        loop = asyncio.get_running_loop()
        for signum in (signal.SIGINT, signal.SIGTERM):
            loop.add_signal_handler(signum, task.cancel)
        with contextlib.suppress(asyncio.CancelledError):
            await task


asyncio.run(main())
```

With no arguments, `handle_item()` reads the session, work and environment IDs from the `ANTHROPIC_*` variables and the per-session secret from `ANTHROPIC_WORK_SECRET`. The secret can instead be passed as `work_secret=` (TypeScript `workSecret`, Go `WorkSecret`). Running on the secret alone needs Python SDK 1.5.0, TypeScript SDK 0.125.0 or Go SDK 1.72.0 or later.